A laptop that has dropped off the company VPN can lose access to an organization whose IP allowlist (beta, for Claude Platform and Claude Enterprise) doesn't include the laptop's current address. The first remedy needs no help from an admin or owner: get back onto a listed network, whether that's the VPN or the office network. Then retry by clicking **Try again**, or by reloading the page if you see no button with that name.